**Second turn of a Claude conversation, Rust. Steps?**

Three, using the Anthropic Rust SDK (beta). Send the first request, append Claude's reply and your next message to the parameters, then send again:

```rust
let reply = client.messages().create(&params).await?;
let params = params
    .add_message(reply)
    .add_message(MessageParam::user("Tell me more."));
let reply = client.messages().create(&params).await?;
```

`params` is the `MessageCreateParams` value you built for the first turn. Passing it as `&params` borrows it, which leaves it available for the next line. The first `add_message` takes the reply itself, and the second takes a new user turn made with `MessageParam::user`. Rebinding the result to `params` means the second `create` call sends the extended conversation.